An infrastructure engineer is asked to host a small service that passes ticket questions to an AI agent and returns the answers. His first question is which database he has to provision so that each answer finds its way back to the right ticket.

For the Linear × Claude Managed Agents quickstart in the anthropics/claude-quickstarts repository, he provisions none. The bridge between Linear and Claude Managed Agents, the agents that Anthropic runs with server-side sessions, is stateless. When it creates a session, it attaches `metadata` with two keys, `linear_session_id` and `linear_org_id`. That metadata is the only routing state. After the agent finishes, the bridge retrieves the session and reads the metadata to post the reply. Since the session carries its own return address, the project has no database and no mapping table.